Several designers at Ruth's studio used personal Claude accounts before the company set up its organization. Ruth tracks their moves in a spreadsheet and updates it by messaging each person to ask whether their chats have arrived.

The Compliance API's `GET /v1/compliance/activities` feed reports these moves with three activity types:

- `account_migration_started`: data, including conversations, projects and files, is being moved from the member's personal account into the organization.
- `account_migration_completed`: the migration finished, and the migrated data is now part of the organization.
- `account_migration_failed`: the migration did not complete.

One request can fetch all three:

```
GET /v1/compliance/activities?activity_types[]=account_migration_started&activity_types[]=account_migration_completed&activity_types[]=account_migration_failed
```

A short script can fill Ruth's status column from the results. Activities become queryable after a short ingestion delay, so a move that has just happened may not appear immediately.